With a long rulebook in its system prompt, a board-game rules helper marks that text for prompt caching and also sets caching for the request as a whole. Its developer now sends only each player's newest question and wonders which setting to repeat.

In a Messages API message thread (beta, header `message-threads-2026-08-12`), which keeps the conversation on the server, the answer depends on where `cache_control` sits:

- **On `system` or `tools`:** it travels with those fields, so it appears only in the create request that opens the thread.
- **At the top level**, such as `"cache_control": {"type": "ephemeral"}`: it is a fixed field, sent with an identical value on every request. Changing it returns a 400 `thread_fingerprint_mismatch`.

Altering the top-level value takes a new create request with the full conversation. The thread itself caches nothing; the developer still chooses the breakpoints.